Dealpuffin, a plugin in the Claude marketplace, serves founders as well as deal seekers. By its listing's account, a founder can use it to list products, sync billing coupons, publish deals, attach verified proof points like MRR (monthly recurring revenue) and uptime, and manage reviews. All five activities run through the Dealpuffin skill and remote MCP, the plugin's Model Context Protocol server.